Amara wrote a hook that steps in when Claude Code asks permission for a shell command and swaps it for her team's own build tool. That build tool is one of the commands she has excluded from the sandbox. She wants to know where the swapped command ends up running.

Claude Code 2.1.328 (November 19, 2026) settled this for PermissionRequest hooks. It changed a shell command that such a hook rewrites to a sandbox-excluded command so that it runs outside the sandbox. What counts is the command after the rewrite.

On 2.1.328 or later, Amara's build tool therefore runs unsandboxed when her PermissionRequest hook substitutes it. She should review what her hook can rewrite commands into, because any rewrite that produces a sandbox-excluded command leaves the sandbox.